The `ui.domain` value that Claude expects on an MCP App's resource (set as `_meta.ui.domain`) can be computed with one `node` command. Replace `https://example.com/mcp` with the exact URL configured for the connector in Claude:

```shell
node -e 'const yourServerUrl = "https://example.com/mcp"; console.log(require("crypto").createHash("sha256").update(yourServerUrl).digest("hex").slice(0,32) + ".claudemcpcontent.com")'
```

The command hashes the URL with SHA-256, keeps the first 32 hexadecimal characters, and appends `.claudemcpcontent.com`. Scheme, path, and any trailing slash all count toward the hash.